Staging uses Docker Compose and production uses Kubernetes for a marina's berth-booking agent. In both, one database account changes the schema and another serves daily traffic. The developer has been granting table permissions by hand after each update and wants configuration to do it.

Self-hosted Claude Managed Agents has a setting for deployments with a separate database role for migrations. The servers need privileges on new tables in order to start, so every upgrade must identify the role that they use. On Kubernetes, set `migrate.grantTo` in the server values file. On Docker Compose, set `store.migrate_grant_to` in `compose.config.yaml`. In either case the value is the servers' role, not the role that runs migrations. Make the change in the new release's files, while the old release is still running.